A travel-planning service built its itinerary chat on Claude Fable 5. The team now wants Claude to think hard about routes and then ease off for packing questions in the same conversation, and they are deciding which model to move to.

The feature for this is per-message effort, a beta on the Claude API that changes the effort level mid-conversation through a system message. Claude Fable 5 does not support it. These models do:

- `claude-fable-5-2` and `claude-fable-5-1`
- `claude-mythos-5-2` and `claude-mythos-5-1`
- `claude-opus-5-6`, `claude-opus-5-5` and `claude-opus-5`
- `claude-sonnet-5-6` and `claude-sonnet-5-5`
- `claude-haiku-5-5`

After choosing one of the ten, the team sends the `mid-conversation-output-config-2026-07-01` beta header and adds an empty system message with `output_config.effort`. Cloud platforms differ in which of these models carry the feature, so a team on Amazon Bedrock, for example, has a shorter list.